**`url_policy` and `urlPolicy`**

`url_policy` (Python) and `urlPolicy` (TypeScript) are options of the beta browser toolset in Anthropic's SDKs. Each takes a function that you write. Before your driver's `navigate` method runs, the SDK calls that function with two arguments: the call's context, a `BetaURLContext`, and the URL exactly as Claude wrote it. In these examples, `MyBrowser` is your subclass of `BetaAbstractBrowserToolset20260801`, `backend` is the object it uses to drive the browser, and the policy function is defined elsewhere in your code.

```python
browser = MyBrowser(backend, url_policy=url_policy)
```

```typescript
const browser = new MyBrowser(backend, { urlPolicy });
```